OPUS is the default audio codec in the `@zoom/rtms` SDK for Zoom RTMS media, and three alternatives exist: L16 (PCM), G.711 and G.722. According to the Zoom plugin's SDK Quickstart, they are selected by number through the `codec` parameter, where L16 is 1, G.711 is 2, G.722 is 3 and OPUS is 4. A separate choice between RTP (1) and RAW_AUDIO (2) is made with `contentType`. Both fields belong to the object given to `client.setAudioParams`.